**I'm new to all this and keep seeing a "Prompt Generator" mentioned. When did Anthropic release it, and what was it for?**

Anthropic introduced the Prompt Generator tool on May 10, 2024, to help users create prompts tailored to specific tasks. That date and purpose appear in the evaluation set of the Claude Cookbook guide "Retrieval augmented generation" (July 2, 2024), whose test questions were based on the Claude documentation of that time. In the guide's recorded run, the Claude 3.5 Sonnet judge accepted a short answer giving the May 10, 2024 date and the purpose of creating customized prompts, and treated those as the essential facts about the tool.